Ranked by effort, earned marketing channels start at low-medium with reviews and ratings, which help credibility, search engine optimization (SEO) and consideration. Two sit at medium: community, for awareness, trust and feedback, and guest content, for audience expansion, SEO and credibility. Influencer or partner work, used to expand the audience and build trust, is medium-high. PR and media, suited to launches, awareness and credibility, is the only one rated high. The ratings are those of the Channel Selection Guide inside campaign-plan, the campaign brief skill in Anthropic's marketing plugin.